Thinking on the Claude API delivers its largest benefit in four kinds of work: math, coding, analysis, and agent work. These have something in common, which is that the answer depends on steps. Because thinking is the work Claude does before it answers, it suits problems that have to be solved in sequence. It does not make every answer better, and a lookup or a short label gains little.